**Label first or summary first? And how do I ask Claude for nothing extra around them in a ticket router?**

Summary first. In Anthropic's example ticket routing prompt, Claude is told to write a one-sentence summary of the request inside `<summary>` tags, then give the classification label inside `<intent>` tags. For a customer asking where to send a positive review, the expected output is:

```
<summary>The user seeks information in order to leave positive feedback.</summary>
<intent>Support, Feedback, Complaint</intent>
```

To rule out extra text, the prompt closes by restating the format and limiting the reply to those two parts:

```
Remember to always include your one-sentence summary before your intent output. The summary should be enclosed in <summary> tags and the intent in <intent> tags. Return only the summary and the intent.
```